Event 1002 in the Windows Event Viewer Application log is treated as an application hang when troubleshooting Claude for M365, Anthropic's add-in that works inside Office apps. A hang means that the app stopped responding, as opposed to a crash, which is event 1000. The meaning of 1002 carries a caveat: it comes from a community answer on Microsoft Q&A titled "Excel freeze: Application Hang error", because no official Microsoft page names the event.